**The `anthropic-ratelimit-unified-*` headers on a Claude apps gateway**

The `anthropic-ratelimit-unified-*` headers are added by a Claude apps gateway to each successful `/v1/messages` response for a developer who has a spend cap. Claude Code uses them to produce its spend warnings and the percentage of the cap that it displays. The spend that a developer sees is the gateway's own estimate, and it is the same figure that the gateway uses to enforce the cap.